**Finding out why connectors did not load**

A help desk technician at a Claude Enterprise organization gets a ticket: a salesperson's connectors were missing in Claude for Outlook this morning. He would normally ask for screenshots.

The organization's custom OpenTelemetry collector holds a better clue. On `agent.query`, the root span of each Claude for M365 turn, `mcp.fetch_status` reports how reading the list of the user's Claude account connectors ended:

- `success`: the list was read.
- `error`: a request was refused or failed.
- `timeout`: a response took more than 5 seconds.
- `no_auth`: the add-in had no Claude sign-in token to send.
- `not_attempted`: the load had not finished by the end of the turn, or the add-in does not load Claude account connectors, as on a third-party platform connection, including one managed from the Enterprise Admin Console.